**Q: Could someone put real numbers on fallback credit? I'm new to this and can't tell whether the saving matters.**

Fallback credit is a Claude Platform beta (`fallback-credit-2026-07-01`) that discounts cached tokens on a retry after a refusal. Say a request reads 100,000 tokens from Claude Opus 5.5's cache and is refused, and you retry on Claude Opus 4.8, where the prompt has the same token count. In USD:

| Retry | Billed as | Cost of those tokens |
| --- | --- | --- |
| Without the credit token | 5-minute cache writes, $6.25 per million | $0.625 |
| With the credit token | Cache reads, $0.50 per million | $0.05 |

These rates are Claude Opus 4.8's. Cache read prices differ by model, so another fallback model needs its own calculation.